**Retrying a managed settings write with an uncertain outcome**

A client that changes the Claude Code managed settings mode or the RBAC Group order can get a response that leaves the outcome open, because the write might have gone through. Sending the request again is safe in this situation. The status code in question is `503`, as returned by the Claude API's Update Claude Code Managed Settings Configuration endpoint, a beta feature that only Claude Enterprise organizations can use.